The clinical-trial-protocol skill in Anthropic's anthropics/healthcare repository gives four examples of concomitant medications (those taken alongside the study intervention) that a protocol may prohibit. They are other investigational agents; chemotherapy, unless specified as a combination; immunosuppressive agents, with specified exceptions for managing immune-related adverse events; and strong CYP450 inhibitors or inducers, if drug-drug interactions are expected. Where a participant took such a drug previously, the protocol should specify a washout period before enrollment.